A developer deciding how an application should present pollable, fetch-later requests to its users will find no required interface in SEP-1686, the Model Context Protocol (MCP) proposal that introduced tasks (created 2025-10-20). Any interface pattern that fits the implementation is allowed, because the protocol itself prescribes none. The proposal states this freedom under its user interaction model for tasks. The statement belongs to the accepted design of the experimental feature shipped in the `2025-11-25` specification, and the current MCP specification holds the authoritative requirements.